**Choosing an image source that can be cleaned up later**

A developer who wants to clear out old product photos after Claude has analyzed them should think about how the photos are sent. Users cannot delete images passed to Claude in general. In either case, uploaded images are not used by Anthropic for model training. The route that does permit removal is uploading once, referencing the returned `file_id` in requests, and deleting the upload where it was made: the Files API.